**Once my AI values are written down, can I file them away and consider the ethics side settled?**

No. Claude Academy's AI Fluency for K-12 Educators course says AI ethics and practice aren't something you "finish." Part II of the Lesson 8 exercise is titled "Commit to keeping it alive." It asks you to add one concrete step to your personal AI value document, the short statement of your intentions, principles, and boundaries. That step is something you will do this year to stay thoughtful as AI evolves. One step is all the exercise asks for, and revisiting district guidance each semester is among the examples the lesson offers.